**I want plain Ctrl+X to insert a newline in Claude Code. What's the full config?**

By default `ctrl+x` is a prefix for chords (multi-keystroke sequences), and a chord in any active context keeps it reserved. In `~/.claude/keybindings.json`, set every default `ctrl+x` chord to `null` in the context that defines it: `Task`, `PermissionPrompt`, `DiffPanel`, `Pane`, `PaneField` and `Chat`. Then bind the key itself in `Chat`. Leave some chords bound, and Ctrl+X still enters chord-wait mode for them.

```json
{
  "bindings": [
    {
      "context": "Task",
      "bindings": {
        "ctrl+x ctrl+b": null
      }
    },
    {
      "context": "PermissionPrompt",
      "bindings": {
        "ctrl+x r": null,
        "ctrl+x ctrl+r": null,
        "ctrl+x y": null,
        "ctrl+x o": null
      }
    },
    {
      "context": "DiffPanel",
      "bindings": {
        "ctrl+x b": null
      }
    },
    {
      "context": "Pane",
      "bindings": {
        "ctrl+x left": null,
        "ctrl+x right": null,
        "ctrl+x up": null,
        "ctrl+x down": null,
        "ctrl+x x": null
      }
    },
    {
      "context": "PaneField",
      "bindings": {
        "ctrl+x x": null
      }
    },
    {
      "context": "Chat",
      "bindings": {
        "ctrl+x ctrl+k": null,
        "ctrl+x ctrl+e": null,
        "ctrl+x enter": null,
        "ctrl+x ctrl+a": null,
        "ctrl+x ctrl+s": null,
        "ctrl+x tab": null,
        "ctrl+x ctrl+=": null,
        "ctrl+x ctrl+-": null,
        "ctrl+x ctrl+_": null,
        "ctrl+x =": null,
        "ctrl+x -": null,
        "ctrl+x": "chat:newline"
      }
    }
  ]
}
```